**How to set up Tenant Restrictions for Claude**

Tenant Restrictions limit a corporate network to approved Claude organizations. Setup is open to Enterprise plans and Console organizations and takes four steps.

**1. Collect the organization UUID.** On an Enterprise plan, open Settings > Account and read Organization ID, or open Organization settings > Organization and access and scroll to the bottom of the page. In a Console organization, open Settings > Organization.

**2. Add the parent ID if it applies.** If you use Centralized Management, or are setting it up, the parent organization ID goes in the header too. It appears under Organization settings > Organization and access in Claude, or Settings > Organization in Console.

**3. Create the proxy rule.** The header value is a list of UUIDs separated by commas with no spaces. A single organization enters only its own UUID, and several organizations, such as partners, are each listed.

```
Rule: Claude Tenant Restriction
Application: claude.ai, api.anthropic.com, claude.com, anthropic.com
Action: Inject Header
Header Name: anthropic-allowed-org-ids
Header Value: <org-uuid-1>,<org-uuid-2>
TLS Inspection: Required
```

The rule covers four domains, and TLS inspection is mandatory.

**4. Test from inside the restricted network** with your organization's API key:

```bash
curl https://api.anthropic.com/v1/messages \
-H "x-api-key: $CLAUDE_API_KEY" \
-H "anthropic-version: 2023-06-01" \
-H "content-type: application/json" \
-d '{"model":"claude-sonnet-4-6","max_tokens":1024,"messages":[{"role":"user","content":"Hello"}]}'
```

The command does not set `anthropic-allowed-org-ids` itself, because injecting that header is the proxy's job.